The `parsed_output` attribute is where the Anthropic Python SDK puts extracted data. It is read from the response that `client.messages.parse()` returns when the call passes a Pydantic model class as `output_format`. Such a call uses structured outputs, the Claude API feature that makes a response follow a JSON schema. The last line below prints the parsed invoice data:

```python
import anthropic
from pydantic import BaseModel


class Invoice(BaseModel):
    invoice_number: str
    customer_name: str


client = anthropic.Anthropic()
response = client.messages.parse(
    model="claude-opus-5-6",
    max_tokens=4096,
    output_format=Invoice,
    messages=[
        {
            "role": "user",
            "content": "Extract invoice data from: Invoice #12345, Customer: Acme Corp",
        }
    ],
)

print(response.parsed_output)
```